Values such as `+5`, `05`, and `1_000` don't fit where a self-hosted Claude Managed Agents server expects an integer, because that type allows plain digits only. A length of time needs its unit attached, so five minutes is `5m`, one hour is `1h`, and thirty seconds is `30s`, the format for durations. Several values in one environment variable are separated by commas, while the settings file holds the same list setting as a YAML list.